**Edits that nobody wrote on purpose**

History can change after it leaves the code that assembled it. SDK middleware, serializers and proxies all handle the request on its way to the Claude API, and an alteration by any of them breaks preserved thinking, the required match between a `thinking` block and the conversation before it. The symptom is a drop on a replay that was sent unedited. The Python script `drop_block_probe.py` includes such an honest replay in its self-test, and a drop there is the migration's first finding.